**Your organization's duties for MCP tunnels on Claude Platform**

The shared responsibility model for MCP tunnels on Claude Platform (a research preview that links a workspace to private Model Context Protocol servers) assigns these duties to your organization:

- Secure tunnel tokens and TLS private keys.
- Manage the server certificate and renew it before expiry.
- Configure OAuth on each MCP server.
- Restrict network access for the proxy and MCP servers.
- Follow the deployment guidance.
- Notify Anthropic of a suspected breach.
- Answer for all content and traffic crossing the tunnel, and comply with applicable third-party acceptable-use policies, including Cloudflare's.